Find the affected calls, move them out of the sandbox, and, only where a move is impossible, see whether the organization that owns the credential can be trusted. That is the order of remedies when code in a cloud sandbox with `limited` networking uses a key from a different Claude organization and gets rejected. Substituting an API key or access token from the organization running the session is not on that list and should not be done. These steps address the Claude API restrictions in limited sandboxes for Claude Managed Agents (beta).